A freelance developer keeps his project specs in Notion and wonders whether his AI coding tool can work with them. Before giving time to a recording, he wants to know whether it covers that.

The claude.com webinar "Building with Claude Code: Inside Notion's AI development workflow" does. One of its four listed topics is how to use Claude Code with Notion through MCP. The other three give the wider picture from Notion's side:

- Notion's GenAI (generative AI) infrastructure priorities and how the company approaches AI development
- Notion's experience as a Claude Code design partner, and the feedback that shaped the product
- How Notion engineers use Claude Code in their daily workflows

Because the webinar is on demand, he can watch it when it suits him, with the MCP topic as his main reason to do so.